**Targets ending in `/*` or `/*/` as critical paths**

Claude Code's critical-path check, which protects directories such as your working directory from `rm` and `rmdir`, treats some targets that end in `/*` or `/*/` as critical paths. These three commands are examples:

```bash
rm -rf logs/*/*
rm -rf logs/*/
cd logs && rm -rf a/*
```

They count because Claude Code can't tell, before the command runs, which directories they reach.